A contractor reviewing a tabletop-RPG game-master bot tells the owner that its history shortening must be rebuilt. The bot summarizes old scenes in its own code and keeps the last few turns, a scheme called keep-tail compaction.

Preserved thinking on the Claude API does not require that rewrite. The feature checks that history before a replayed `thinking` block is unchanged, but keep-tail and background compaction have no append-only client-side form without the `compact-2026-09-04` beta (on-demand compaction).

The owner should measure the scheme the bot already has, choose `error` or `drop_block` for `prefix_mismatch_behavior`, and record the decision. Since the bot writes the summary itself, it can either remove the thinking from the kept turns or send `drop_block`. A planned drop after one's own summary is a recognized use, though evals on the workload should come before relying on it.